**Which of three similar identifiers to enable**

Reviewing a runbook for an e-commerce product-description generator, an engineer finds three program names that look alike and can't tell which one gets switched on. Anthropic has approved the company's application to let merchants control the storage for their retained Claude conversations on Amazon Bedrock.

Only the platform program for Enterprise Frontier Safeguards (EFS) is enabled on the account:

```bash
aws bedrock put-trusted-access-program-account-enrollment \
  --program-identifier anthropic-efs-platform \
  --opt-in enabled \
  --region us-east-1
```

The other two stay disabled at the account level: `anthropic-efs`, which is EFS itself, and `anthropic-edc`, which is Enterprise Data Controls. Enabling `anthropic-efs` by mistake would put EFS on the whole account, defeating the isolation between end customers and possibly causing 400 errors for requests that don't name a linked project.